**The `ask` control on a connector tool**

`ask` is a per-tool control that an organization sets on a claude.ai connector (an MCP server from claude.ai). Outside the Claude desktop app's local and SSH sessions, it makes Claude Code prompt on every call Claude makes to the tool, giving the reason `Your organization requires approval for this tool`. The prompt shows even in the `acceptEdits`, `auto` and `bypassPermissions` permission modes. An allow rule that matches the tool doesn't skip it, and the terminal offers no way to save your choice.